A team working on a demanding AI task can raise its success rate in stages. Refined prompt language and a skill that makes output formatting reliable bring one rise. A rubric for the AI to check its own work against, together with adversarial checks for extra validation, brings another. This progression, tracked across fifty attempts at a single task, is the example that Claude Academy uses to illustrate task success in "Building AI-fluent organizations."